A startup founder in Los Angeles assumes a signed separation agreement will settle everything with a salaried support specialist who often worked long weeks without overtime pay.

The termination-review skill in the employment-legal plugin, from Anthropic's anthropics/claude-for-legal repository, warns otherwise when its exempt misclassification flag fires. According to the warning, a misclassified employee who is terminated has a ready-made FLSA and state-wage claim with liquidated damages, attorneys' fees and, in California, PAGA exposure. The separation agreement may not be able to release that cleanly.

The skill also calls a terminated plaintiff with unpaid-overtime exposure "the most litigated wage-and-hour fact pattern in these states", meaning states with a high exempt salary threshold such as CA, NY, WA, CO and AK. Its instruction is to route to `/employment-legal:wage-hour-qa` for a classification check before termination.